Full access is required for saving a person, conversation or note and for emailing a contact card, which are the jobs of the remember and share-person skills. Getting a briefing, researching a person and seeing who to contact this week are read-only tasks, handled by catch-up, get-to-know and reach-out. This split belongs to the Bondery plugin, a personal relationship manager in the Claude marketplace.